A solo practitioner hears that other lawyers are publishing their own AI add-ons online. She would like to try some, but nobody certifies them, and installed code runs with access to her matter files. The `legal-builder-hub` plugin in Anthropic's Claude for Legal finds and vets these community skills.

Her first step is `/legal-builder-hub:cold-start-interview`, which does a practice profile interview and gives a starter-pack recommendation. To search, `/legal-builder-hub:registry-browser` looks through watched registries, the lists of community skills that the hub follows. `/legal-builder-hub:related-skills-surfacer` suggests community skills based on her activity in other plugins. To judge a candidate, `/legal-builder-hub:skills-qa` evaluates it against the Design Framework, the same design review that first-party plugins go through. When she picks one, `/legal-builder-hub:skill-installer` installs it with trust checks.